**Q: I've still got a handful of uncategorized transactions and I'm impatient for my cash forecast. How does Anthropic's close-month skill deal with that?**

The close-month skill in the small-business plugin places a hard gate between the close and the forecast. It tells Claude not to start the forecast until you, the owner, have signed off on the close, and to say plainly what is waiting. If flagged items are still open, Claude is told to name them and ask whether you want to forecast anyway, which leaves the choice with you. The skill's stated reason is that "A forecast built on eleven uncategorized transactions is a forecast built on a guess, and the owner deserves to know which they are getting."